**Raising instead of returning `{"error": ...}` in a Claude agent**

In a hand-written Python loop on the Claude API that sets `is_error` in its `except` branch, a failure gets flagged by arriving as an exception. An example calendar agent is built on that rule: its dispatcher signals all problems by raising, with no error dicts returned. A tool name that matches no branch falls through to the last line:

```python
raise ValueError(f"Unknown tool: {name}")
```

The loop catches it and sends Claude a `tool_result` carrying the message and the `is_error` flag. The dispatcher written this way is `run_tool(name, tool_input)`.